A travel agent's developer has added "View hotel" links to a results card displayed inside Claude. Testers click them and no page opens.

The card is an MCP-app widget, which lives in a sandboxed iframe in the host (Claude Desktop or claude.ai). As the `build-mcp-app` skill of Anthropic's `mcp-server-dev` plugin explains, that sandbox lacks `allow-popups`, so both `window.open()` and `<a target="_blank">` do nothing. Outbound links are host-mediated instead: the widget's `App` instance, from `@modelcontextprotocol/ext-apps`, asks the host to open the address.

```js
await app.openLink({ url });
```

For the existing hotel anchors, the developer intercepts each click, cancels the default navigation with `e.preventDefault()`, and passes the anchor's own address to the same call:

```js
el.addEventListener("click", (e) => {
  e.preventDefault();
  app.openLink({ url: el.href });
});
```